**A small test VM for self-hosted Claude Managed Agents**

Imagine the only spare machine is a virtual machine with one CPU. It falls short of what the Docker Compose stack for self-hosted Claude Managed Agents calls for, which is at least two CPUs on x86-64 or Arm. The stack still provides for smaller hosts: while creating the `.env` file, record the number of CPUs the host actually has. The variable that takes this count is `CMA_SANDBOX_CPUS`, and for this machine its value is `1`.